`responded`, `window_ended` and `ended_by_anthropic` are the listed values of `status.reason.type` in a closed Safety Case file, under Enterprise Frontier Safeguards (beta). A Safety Case is Anthropic's request to investigate a set of messages. The first value means Anthropic has your response. The second means no valid response came within 7 calendar days of `created_at`. The third means Anthropic ended the case before the 7 calendar days were over. More values can be added, and `status.reason` is `null` when Anthropic gave no reason.